ABA Formal Op. 512 (2024) applies lawyers' existing duties to generative AI rather than prohibiting its use, according to Anthropic's June 2026 guidance on using Claude for legal work. Those duties are competence, confidentiality, supervision, and verification. State and local bar opinions issued since then, including those of Florida, D.C., New York City, Pennsylvania, Texas, Oregon, and Alaska, take the same approach. Anthropic likens this to email and cloud storage, which lawyers may use with reasonable care in selecting and supervising the vendor. The guidance is not legal advice.